Being able to open Claude Code or Cowork does not show that the Business Associate Agreement (BAA) applies to it. Members of a Claude Enterprise organization keep access to both products, where an Owner has turned them on, after HIPAA is enabled but before the HIPAA configuration is applied. Until that organization setting is applied, the BAA leaves Cowork uncovered and leaves Claude Code uncovered unless the organization has zero data retention (ZDR) for Claude Code, an option limited to qualified accounts that covers the terminal and the Code tab of Claude Desktop.